For weeks, the maintainer of a sheet-music catalog has kept a text file noting which scans he uploaded to Claude Platform on AWS and which bulk tagging runs he started. The notes have drifted out of date, and he would like something he can simply look at.

The Claude Console at `platform.claude.com` already offers that. **Files** is where he views and manages uploaded files, **Batches** covers batch processing jobs, and **Skills** does the same for Agent Skills.

All three pages read and write their data through the AWS gateway, which means IAM actions for Claude Platform on AWS govern access to them. When he later brings in a volunteer to check on the tagging runs, what she can do on **Files**, **Skills**, and **Batches** follows from the IAM actions that her AWS principal is allowed.